**Will a new runner fill in tool results that I didn't record?**

*My saved history has Claude's `tool_use` turns but not what the tools returned. I figured a restarted Python tool runner would be fine with that.*

The Claude API rejects such a history. A turn that continued with a tool call has two halves: the assistant message and the `tool_result` user turn that answers it. If the assistant half is present and the tool-result half is missing, the restart fails.

While iterating the beta runner from `client.beta.messages.tool_runner(..., stream=True)`, record both. Append the message from `stream.get_final_message()`, and when `stop_reason` is `tool_use` or `pause_turn`, append `runner.generate_tool_call_response()` unless it is `None`. A paused turn is the exception, since it has no tool-result turn to add.